Deciding which social media comments and mentions deserve a reply, which can be left, and which should be handed to a person is a sorting job that the Bolta for Social Media plugin for Claude assigns to one component. That component ranks the waiting items by urgency and buying interest, and the plugin's marketplace listing sets the threshold for using it at 10 or more waiting reply drafts, comments or mentions. Its name is community-triage.